**Q: I assumed `CLAUDECODE` being set proves Claude launched my CLI. A user says they see my plugin hint tag in their IDE terminal when typing the command themselves. What's going on?**

`CLAUDECODE` is broader than you assumed. Every Claude Code version sets `CLAUDECODE=1` in commands run through the Bash and PowerShell tools and in hook commands, which is why gating your `<claude-code-hint />` tag (the stderr line recommending an official-marketplace plugin) on it reaches the most users. IDE extensions also set the variable in their integrated terminals, though. A check on `CLAUDECODE` alone therefore prints the tag when a person runs your CLI there by hand.

If you can require Claude Code v2.1.172 or later, check `CLAUDE_CODE_CHILD_SESSION` instead, which only subprocesses started by Claude Code carry.